**Q: I've got a filled-out employment-legal CLAUDE.md sitting in the old plugin cache folder. I assume that's lost and I have to redo the whole interview?**

No, it can be carried forward. The `cold-start-interview` skill of the `employment-legal` plugin (anthropics/claude-for-legal) looks at the old cache path:

```
~/.claude/plugins/cache/claude-for-legal/employment-legal/*/CLAUDE.md
```

Two conditions apply. The file there must be populated, meaning it has no `[PLACEHOLDER]` markers, and no file may exist yet at the config path, `~/.claude/plugins/config/claude-for-legal/employment-legal/CLAUDE.md`. When both hold, the skill instructs Claude to copy the file to the config path and tell you what was migrated.